Did truncated search queries change how Claude Fable 5.2 compared with Claude Opus 5.5? Anthropic ran both again on November 6 and 7, 2026. On 43 shared tasks, Fable 5.2 at `high` effort trailed by 0.9 points when long queries were cut and 1.9 when they were refused, a 1.0-point difference that was not measurable. Queries over 120 characters, trimmed at the last whole word, made up 57% to 59% of pre-release Fable 5.2's searches, 49% of Claude Sonnet 5.5's, and 26% to 31% elsewhere. The limit belonged to Anthropic's DeepResearch Bench II harness.